Credential precedence in the SDK client for Claude Models on Google Cloud (Anthropic managed) decides which credential is used when several are available. The client checks in this order and takes the first one it finds:

1. A token provider (a function or token source that returns an access token) passed when the client is created.
2. A Google credentials object passed when the client is created.
3. Application Default Credentials (ADC).